Each new model release raises the question of which model suits a particular use case. One Code with Claude London session addresses that decision with practical methods for testing and comparing models against the use case you actually have, so that the choice can be made with confidence whenever a release ships. That session is titled "Picking the right model", and a recording of it can be watched from its page on claude.com.